Disposal is the last stage of the Unity Lifecycle Workflow, which the Zoom plugin's Video SDK skill documents in the anthropics/knowledge-work-plugins GitHub repository. The Unity app cleanly disposes of the SDK wrapper and its resources in two situations: when it leaves the session and on a scene switch. The flowchart ends with "Leave session" followed by "Dispose wrapper/resources."